**Writing a Java client for Claude Managed Agents. How do I control which tool calls need my OK, and what values are allowed?**

Set a permission policy on each tool. In Claude Managed Agents (beta) the field is `permission_policy`, written `permissionPolicy` in Java and PHP and `PermissionPolicy` in C# and Go. It accepts `always_allow`, `always_ask` or `auto`, and it replaces the Claude Agent SDK's `permission_mode` and `can_use_tool` (`permissionMode` and `canUseTool` in TypeScript).

When a call pauses for approval, your client responds by sending a `user.tool_confirmation` event. To review every call to a built-in tool, choose `always_ask`. With `auto`, the server evaluates each call instead, and one that it evaluates as safe runs without reaching your client.